**One approval mechanism for built-in, MCP and custom tools**

Agent toolset calls, MCP tool calls and custom tool calls are all approved the same way in Claude Managed Agents, a beta feature. Look at the permission outcome recorded on the tool-use event. Only `"ask"` invites an answer, given once per call. For `"allow"` or `"deny"`, an attempted confirmation is rejected with a 400 error, so a denial made by the server under the `auto` policy cannot be overridden by your client. The outcome field is `evaluated_permission` (Java and PHP: `evaluatedPermission`; C# and Go: `EvaluatedPermission`), and the answer is a `user.tool_confirmation` event.